When personal data is sent to a country that has no adequacy decision, a transfer impact assessment needs to be completed, and any gaps it finds need technical, organizational or contractual supplementary measures. When the data includes UK personal data, the agreement needs the UK International Data Transfer Addendum. A reviewer of a Data Processing Agreement finds these conditions in the DPA checklist of the compliance-check skill in Anthropic's legal plugin, whose assessments should be reviewed by qualified legal professionals.